The `MCP-Protocol-Version` header was not defined in Model Context Protocol (MCP) versions earlier than `2025-06-18`, so clients on those versions may omit it. On Streamable HTTP, revision 2026-07-28, a server that supports such older clients MAY treat a request without the header as protocol version `2025-03-26`. A server that does not support them MUST reject any request lacking the header.